**Forum Answer: "My render job is slow and my service is in Rust. Can I use the tool runner?"**

> I'm building a Claude agent on the Messages API that starts video renders. I want the tool to reply immediately with `status: "running"` and not hold everything up. The service is written in Rust. Everyone tells me to use the tool runner.

The advice you heard is the right default. For an agent with custom tools on the Messages API, the SDK's tool runner (beta) is recommended over writing the loop by hand. It sends the request, notices when Claude asks for a tool, executes your function, passes the output back, and goes around again until Claude stops calling tools.

Your project falls outside that default for two independent reasons.

The first is language. The runner ships in seven SDKs: Python, TypeScript, Java, Go, Ruby, PHP, and C#. Rust is not among them, so a Rust agent uses the manual agentic loop, in which your own code performs each of those steps.

The second is the render tool. A slow tool call that is answered right away with `status: "running"` is an async tool, and the tool runner doesn't support async tools. Rewriting the service in Go or TypeScript would therefore not bring the runner into play for this tool, and you would still write the loop yourself.

For completeness, the other cases that call for a manual loop are human-in-the-loop approval, custom logging, and conditional execution. If you later build an agent in one of the seven languages with none of these needs, start from the runner. Those SDKs also convert an MCP server's tools into runner tools, so that bridge is code you should not write.